Priya runs the on-call rotation for a food-delivery app. Whenever checkout breaks, someone opens Sentry, copies a stack trace, and pastes it into the incident thread so everyone can look at it. Half the time the paste is cut off, and someone has to go back for the rest.

Claude Tag has a Sentry connector that covers this chore. Once Sentry is connected, Claude can pull errors and stack traces into incident threads itself. This works in any channel where the Sentry connector is on, so Priya should check that her incident channel is among them.

The connector is set up under **Organization settings > Claude Tag > Claude's connectors**, using a token created in Sentry. Pairing it with the Sentry plugin from Anthropic's plugin marketplace tells Claude how to call Sentry's API when it goes to fetch those errors.